**Delete**, in the three-dot menu on an uploaded desktop extension's row in **Organization settings > Connectors**, removes that extension from a Claude Team or Enterprise organization after a confirmation. It doesn't uninstall the extension from members' machines. Copies that members installed in Claude Desktop stay on their computers, and they keep running while the allowlist (the organization's list of permitted extensions) is off.